**Recognizing memory tool calls**

When a `tool_use` block from the Claude API beta Messages endpoint (POST `/v1/messages`) comes from the memory tool, the name it carries is `memory`, without a date suffix. Code that routes tool calls should therefore match on that short name. The dated string belongs in the tool definition's `type` field, which reads `"memory_20250818"`, while `name` is fixed as `"memory"`:

```json
{
  "name": "memory",
  "type": "memory_20250818"
}
```